`DELETE /v1/organizations/federation_rules/{rule_id}/workspaces/{workspace_id}` takes one workspace away from a Workload Identity Federation (WIF) rule in the Claude Admin API. It belongs to a small family of per-rule paths. The parent collection, `/v1/organizations/federation_rules/{rule_id}/workspaces`, accepts `GET` and `POST` for managing the workspaces in which the rule can mint tokens. The rule itself lives at `/v1/organizations/federation_rules/{rule_id}`, where `GET` reads it and `POST` updates it. All of these require an `org:admin` OAuth token.